**A valid `task_budget` request in Python**

`task_budget` gives Claude an advisory token allowance for a whole agentic loop. This beta feature needs the Messages API, a supported model and the header `task-budgets-2026-03-13`. Its `total` may not be lower than 20,000 tokens on any supported model; a smaller number returns a 400 error. The Python call below uses the smallest accepted value. Java and PHP name the field `taskBudget.total`, while C# and Go name it `TaskBudget.Total`.

```python
client = anthropic.Anthropic()

with client.beta.messages.stream(
    model="claude-opus-5-6",
    max_tokens=128000,
    output_config={"task_budget": {"type": "tokens", "total": 20000}},
    messages=[{"role": "user", "content": "List the failing tests."}],
    betas=["task-budgets-2026-03-13"],
) as stream:
    response = stream.get_final_message()
```